**Reading Anthropic's prompt caching measurements**

Anthropic priced recorded token counts with and without the cache discount, each model at its default effort. The results are internal and directional.

| Workload | Model | Token cost per task without caching |
| --- | --- | --- |
| Claude Managed Agents task set (short sessions) | Claude Haiku 5.5 | 1.7x the cached cost |
| SWE-bench Pro | Claude Sonnet 5.5 | 3.1x |
| SWE-bench Pro | Claude Opus 5.5 | 3.3x |
| Small bug-triage agent | Claude Sonnet 5.5 | 7.3x |

The billing mechanism explains the gaps. An agent loop resends its conversation whether or not caching is on. With caching, the repeated prefix is billed at the cache-read rate in place of the input price. That rate is a tenth of the input price or less, and the exact figure differs by model. The prefix also processes faster, and each turn pays the 1.25x cache-write rate only on what is new. Because the default lifetime is 5 minutes and agent turns arrive seconds apart, most tokens on each turn get the discount.

The multiple is not a fixed property of a model: Claude Sonnet 5.5 appears at both 3.1x and 7.3x. The saving varies with the number of turns, because shorter loops re-read less.

The table also does not rank models. In rising order of cost and capability, the newest models measured are Claude Haiku 5.5, Claude Sonnet 5.5, Claude Opus 5.5 and the frontier model, Claude Fable 5.2. For high-volume work whose outputs you can check, Claude Haiku 5.5 is the first to try.